**Q: I sign in with the CLI on my laptop for Claude Managed Agents. Should our CI pipeline do the same?**

No, those two situations have different recommendations. When you use Claude Managed Agents (beta) on the Claude API for local development, signing in with `ant`, Anthropic's command-line tool, is the recommended method:

```bash
ant auth login
```

That command opens your browser. For code running in CI, or on a server with an identity provider, set up Workload Identity Federation instead. So keep the CLI sign-in on your laptop and use Workload Identity Federation in the pipeline. An API key in the `ANTHROPIC_API_KEY` environment variable is another supported way to authenticate.